**Decision guide: which document to open when a Zoom Windows Meeting SDK integration misbehaves**

The Zoom plugin in Anthropic's `knowledge-work-plugins` repository is a partner-built Claude plugin for planning, building and debugging Zoom integrations. Its `zoom-meeting-sdk-windows` skill documents the native C++ Meeting SDK for Windows. Three of the skill's files serve different debugging situations.

**You want a short check before digging deeper.** Open `RUNBOOK.md`. The skill lists it under Operations and describes it as a "5-minute preflight and debugging checklist."

**You have an error code and need its meaning.** Go to Common Issues, stored at `troubleshooting/common-issues.md`. For the question "What error code means what?", the skill points to this guide, whose tables cover these categories:

- SDKERR
- AUTHRET
- Login
- BO
- Phone
- OBF

**Your custom UI or event flow is not working.** Start with the SDK Architecture Pattern document, `concepts/sdk-architecture-pattern.md`. According to the skill, it is the fastest way to understand how the Windows Meeting SDK fits together, and it should be read first when the problem involves custom UI or event flow. The skill also sends the questions "How does the SDK work?" and "How do I implement [feature]?" to this file. In the skill's account, every feature follows the same 3-step pattern, controllers are singletons, and event listeners use the observer pattern.

In short, the runbook supplies a quick checklist, Common Issues decodes a specific code, and the architecture document explains the overall design.